Each Claude for Government tenant, meaning an agency's deployment, sets an idle timeout. A member whose Claude Desktop session stays idle past that limit has to sign in again, and doing so reconnects the app. Administrators can treat reports of this as normal. The text that Claude Desktop shows in this situation is **Your session has expired**.